A university librarian assembling a student handout about the campus Claude accounts pasted in links to the terms she had accepted on her personal Claude account. She assumed the same documents covered everyone. For Claude for Education they need care. The Anthropic Consumer Terms of Service and Privacy Policy do not apply to use of the Claude for Education plan where Anthropic acts as the data processor. Anthropic's Privacy Policy does describe how Anthropic collects, uses and shares personal information when it acts as a data controller in providing the Claude services to the university. Use of a Claude for Education plan account is governed by the agreement between Anthropic and the university, so the handout should point students to their Claude for Education administrator for details of that agreement.